Adaptive thinking isn't an option on several older Claude models, which leaves a fixed `budget_tokens` budget as their single form of thinking. That form is extended thinking, the deprecated `"enabled"` type. Where a platform continues to serve them, this holds for Claude Sonnet 4, Claude Opus 4, Claude Opus 4.1, and Claude Sonnet 4.5. The model deprecations page gives the status of each one.